**Which connected services skip the prompt**

Before a rollout at a design agency, Henrik is writing a staff handout and needs to say which services Claude will read from without asking.

In Claude Desktop on 3P, version 20.3155.0 or later, a tool that its MCP server marks as read-only and that has no `toolPolicy` entry runs without a prompt in tasks, chats, and scheduled tasks in the Claude tab on these servers:

* **Microsoft 365**: the local connector, and the remote connector at `microsoft365.mcp.claude.com`. From 20.12914.0, a self-hosted Microsoft 365 server can also qualify.
* **Google**: Google's own servers for Gmail, Calendar, Docs, Drive, Sheets, and Slides.
* **Other services**: the servers that Asana, Atlassian, Box, Canva, Figma, HubSpot, Intercom, Linear, monday.com, Notion, and Slack run themselves.

The agency also uses Descript and Granola, so Henrik adds that on those servers only some of the read-only tools qualify.